`server.shutdown_delay` (`CMA_SERVER__SHUTDOWN_DELAY`) is the length of time that a self-hosted Claude Managed Agents server keeps serving after it receives a stop signal. Throughout that period, the server's readiness probe answers `not_ready`. The value is a duration, meaning a number with a unit, and it defaults to `0s` with a maximum of `5m`.

```yaml
server:
  shutdown_delay: 30s
```